A publishing house screened staff prompts through its own server for months, disabled the arrangement during a migration, and has now allowed it again. The platform developer notices that the server's request log stays empty.

This is expected behavior of Inference hooks, the Claude Enterprise feature that holds requests for a verdict from an AI security server. The feature is switched on in claude.ai under **Organization settings**, on the **Data and privacy** page, in the **Inference hooks** section, with **Allow for your organization**. That switch unlocks the Inference hooks settings page, and every time it is turned on it also forces **Enforce verdicts** off. Allowing the feature therefore never begins inspection, even for a configuration that was enforcing before. Inspection resumes once an Owner or Primary owner turns **Enforce verdicts** back on.